When a contractor leaves an animation studio, an offboarding script removes that person from the studio's groups in its Claude organization and logs which group each removal affected. Following a move to Claude API version `2026-10-21`, the log shows an empty value where the group identifier used to be.

The script uses the Admin API's RBAC (role-based access control) group members. In version `2026-10-21`, group members no longer return `group_id`, and the field to read is `rbac_group_id`. The change applies in two places: the group member objects themselves and the response returned when a member is removed.

This script touches both. It reads member records to find the contractor's memberships, and it reads the removal response to write its log line. The developer replaces `group_id` with `rbac_group_id` in each spot for all requests sent with `anthropic-version: 2026-10-21`.